Progress on fanned-out work became visible in Claude Code 2.1.161, when `claude agents` rows began to put a `done/total` count ahead of the detail and peek began to show the item that had been running longest. Version 2.1.162 then exposed the reason a session is waiting, such as a permission prompt that blocks it. That information appears in the output of `claude agents --json` under the name `waitingFor`.